`disable_parallel_tool_use` is the Claude API setting, placed inside `tool_choice`, that stops Claude from calling multiple tools in one response. Its spelling varies by SDK language. The Java and PHP SDKs name it `disableParallelToolUse`, starting with a lowercase letter. The C# and Go SDKs name it `DisableParallelToolUse`, starting with an uppercase letter.